The `rfq-to-quote` skill in Claude for Manufacturing runs step 6, which pulls cost history and routings, before step 7, the design step. The order is deliberate: where a current-revision routing exists, the design is a cross-check rather than the basis of the price. Step 7 can be skipped, but Gate 3, where the estimator confirms the design, never is. Even a repeat part stops at Gate 3, on its routing and tolerances.